Bash and file operations with no web tools is a fitting setup for an agent that only writes and runs small scripts. Claude Managed Agents (beta) reaches it by enabling the prebuilt tools and then marking `web_search` and `web_fetch` with `"enabled": False` in `configs`, in line with the rule that an agent holds only the tools it needs. The tool type that carries those settings is `agent_toolset_20260401`, shown here in the Anthropic Python SDK.

```python
agent = client.beta.agents.create(
    name="Script Runner",
    model="claude-opus-5-6",
    system="You write and run small scripts.",
    tools=[
        {
            "type": "agent_toolset_20260401",
            "configs": [
                {"name": "web_fetch", "enabled": False},
                {"name": "web_search", "enabled": False},
            ],
        },
    ],
)
```